**Model ID translation in self-hosted Claude Managed Agents**

Agents refer to models by Claude API IDs, such as `claude-opus-5-6`, and the self-hosted server translates those IDs for the configured inference provider. Two settings let an operator control the translation.

The first is `model_id_overrides`, which sits under `inference` in a cloud provider's settings. It is for the case where your cloud account has a model under an ID other than the one that the server sends. Each entry pairs a Claude API ID with the account's ID. On Microsoft Foundry, for example, it can point to a deployment with another name:

```yaml
inference:
  provider: foundry
  foundry:
    resource: my-resource
  model_id_overrides:
    claude-opus-5-6: team-a-opus
```

An override cannot substitute one model for another. The server builds every request for the model that the agent names, so the two IDs have to identify the same model.

The second is `inference.gateway.model_map`, used when `inference.provider` is `gateway` and calls go to a model gateway that you run. It lists the gateway's ID for each model that agents may name, with every value in quotes. A model without an entry is refused. Under the `vertex-raw-predict` format, values can't include a colon.

Whether the model ID appears in the gateway `url` depends on the format:

- `bedrock-invoke`: an `https://` route containing `{model}` and ending in `/invoke`.
- `vertex-raw-predict`: the `rawPredict` route, ending in `/{model}:rawPredict`.
- `anthropic-messages`: the full URL of the Messages route, such as `"https://llm-gateway.example.com/v1/messages"`, without `{model}`.